**`mcp_servers` on a subagent only: a GitHub example**

`mcp_servers` declares the MCP servers of one agent definition in Claude Managed Agents (beta). In this Python SDK example only the researcher declares GitHub, so the lead has no access to it. The session's `vault_ids` supply the GitHub credential to the researcher's thread. The `multiagent_20261001` type isn't available on Amazon Bedrock.

```python
research_agent = client.beta.agents.create(
    name="researcher",
    model="claude-haiku-5-5",
    mcp_servers=[
        {"type": "url", "name": "github", "url": "https://api.githubcopilot.com/mcp/"},
    ],
    tools=[{"type": "mcp_toolset", "mcp_server_name": "github"}],
)

lead_agent = client.beta.agents.create(
    name="lead",
    model="claude-opus-5-6",
    tools=[{"type": "agent_toolset_20260401"}],
    multiagent={
        "type": "multiagent_20261001",
        "subagents": {
            "type": "enabled",
            "predefined_agents": [{"type": "agent", "id": research_agent.id}],
        },
    },
)

session = client.beta.sessions.create(
    agent=lead_agent.id,
    environment_id=environment.id,
    vault_ids=[vault.id],
)
```